For a cloud environment whose networking is limited, Claude Managed Agents (beta) needs a name and a cloud configuration. Start with the bare configuration, and leave `AllowedHosts`, `AllowPackageManagers` and `AllowMcpServers` unset unless the job at hand requires one of them. In C#, the configuration is a `BetaCloudConfigParams` holding a `BetaLimitedNetworkParams`, and the method that receives it is `client.Beta.Environments.Create`.

```csharp
using Anthropic.Models.Beta.Environments;

var config = new BetaCloudConfigParams { Networking = new BetaLimitedNetworkParams() };
var environment = await client.Beta.Environments.Create(new()
{
    Name = "build-env",
    Config = config,
});
```